Statuses 401, 403 and 404 from the IP allowlist endpoints of the Claude Admin API (beta) point to access problems. A 401 means the credential is missing, invalid, scoped to a workspace, or created for a parent organization. A plain 403 means the Enterprise Admin API key lacks the scope, or the linked account's role can't manage the allowlist. A 404 means a missing beta header, an access token without `org:admin`, a credential mismatched to the organization type, or an individual Claude Console account. Organizations that a cloud platform manages receive 403 or 404.